What makes a new version of an agent appear in Claude Managed Agents? The trigger is a real difference in the agent, the persistent object holding model, system prompt and tools. The rule is tied to the change and reads: an update that changes the agent creates a new version. Swapping in a different system prompt is one example that meets this condition. Java code submits that kind of change with the beta method `client.beta().agents().update(...)`.